**I picked Opus 5.6 in Claude Code, but one answer came back labeled with a different model. I never turned on anything like that. What happened?**

You saw automatic model switching, which needs no setup. In the Claude apps and Claude Code, it is enabled by default the first time you select Claude Opus 5.6, Opus 5.5, or Opus 5. When a safety classifier flags a request in a category that falls back, Claude re-runs the blocked request on a less capable model within the same conversation. For a switch in your main conversation, Claude shows a notice and labels the response with the model that answered. The Claude API differs: automatic switching isn't active there by default, and customers must opt in and configure fallbacks.